The `k12-lesson-plan-creation` skill from Anthropic's `anthropics/k12-teacher-skills` repository lists three non-negotiables for English language arts lessons in grades 6–8. Students do analysis, not summary, which means the task requires an arguable claim that the text must be cited to support. A literary text is paired with an informational source where possible. Argument writing includes a counterclaim by grade 8.